**What a plugin command should do when things go wrong**

Missing files, invalid arguments, a script that fails to execute and missing dependencies are situations a Claude Code plugin command should be ready for. When an error occurs, the message should do three jobs: say what went wrong, propose a fix and point to alternatives. This advice appears as the "Handle edge cases" and "Provide helpful error messages" items in the best practices of the command-development reference, which belongs to the plugin-dev plugin in anthropics/claude-plugins-official.